**`identity_token_provider` and its equivalents across Anthropic SDKs**

`identity_token_provider` is the Python SDK option that receives an Okta token when a workload uses Workload Identity Federation with the Claude API. Each of the other SDK languages has its own name for the same role.

| SDK language | Option |
|---|---|
| Python | `identity_token_provider` |
| TypeScript | `identityTokenProvider` |
| PHP | `identityProvider` |
| C# | `IdentityTokenProvider` |
| Go | `option.WithFederationTokenProvider()` |
| Java | `IdentityTokenConfig` |
| Rust | `.identity_token()` |